**Image-only user messages**

An image-only user message is one whose `content` list holds an image block and no text block. Claude accepts it. In the Claude Cookbook's vision best-practices notebook (May 8, 2024), which uses the Anthropic Python SDK and `claude-opus-5-5`, the image `circle.png` carried no question either, and Claude responded by describing the picture.

```python
import base64
from anthropic import Anthropic

client = Anthropic()

with open("../images/best_practices/circle.png", "rb") as f:
    data = base64.b64encode(f.read()).decode("utf-8")

message_list = [
    {
        "role": "user",
        "content": [
            {
                "type": "image",
                "source": {"type": "base64", "media_type": "image/png", "data": data},
            },
        ],
    }
]
response = client.messages.create(model="claude-opus-5-5", max_tokens=2048, messages=message_list)
```